**`client.organization.telemetryDestinations.test`**

`client.organization.telemetryDestinations.test(destinationID)` is the Anthropic TypeScript SDK method that tests one of an organization's telemetry destinations. Its signature has one argument, the destination ID, and no params object. The method sends POST /v1/organizations/telemetry_destinations/{destination_id}/test, and what it returns is a `TelemetryDestinationTestResponse`.

```ts
// Returns TelemetryDestinationTestResponse
const result = await client.organization.telemetryDestinations.test(destinationID);
```